How does a team know when to give up on an idea? The makers of a Claude-powered employee-onboarding assistant keep rewording their prompt to cut cost, and after each flat result someone suggests that one more rewrite might work.

A named falsifier ends that cycle. It is a statement registered in a round's proposal, before measuring, in the form "if X happens, the lever is dead," with a commitment to say so. A lever is the axis being changed, here the prompt. The team might register: "If tool calls per case do not fall, the prompt lever is dead."

One measured Claude cost search shows the value. Both round-2 cells (configurations under test) landed just below the optimizer's predicted intervals. The optimizer said so and re-centered, and the falsifier it registered for round 3 cleanly caught that the prompt lever gave no win.